`stateless_http` and `json_response` are two arguments of the `FastMCP` constructor, the Python class used to create a Model Context Protocol (MCP) server. Each is turned on by setting it to `True`:

```python
mcp = FastMCP(stateless_http=True, json_response=True)
```

Both flags control fundamental aspects of how the server behaves over the StreamableHTTP transport. The right values depend on the server's scaling requirements and on the functionality it has to offer, so a developer should understand both flags before scaling the server or deploying it to production.